**Anything to read on why Claude Code's plan mode and compaction are designed the way they are?**

Read "Lessons from building Claude Code: Prompt caching is everything" on the claude.com blog. The post gives the design rationale for three parts of Claude Code: plan mode, deferred tool loading, and compaction. Its address is https://claude.com/blog/lessons-from-building-claude-code-prompt-caching-is-everything.

Some background on prompt caching helps before you start. The API caches by exactly matching the start of each request, called the prefix, against content it recently processed. A change anywhere in that prefix forces everything after it to be recomputed, which is why Claude Code orders each request with rarely changing content first.